After enabling Resumable Messages, a beta feature, a smart-home assistant occasionally hangs. It streams Claude's responses from the Messages API, and when a thinking block closes it waits for that block's signature before moving on.

The cause is a flag that the code ignores. When a request enables Resumable Messages, a `content_block_stop` event, which marks the end of a content block, can have `incomplete: true`. A block closed this way is not part of the final `content`.

The handler for `content_block_stop` should check the flag first. If `incomplete` is `true`, it should not wait for the block's thinking signature. For a tool call, such as a command to dim the lights, it should not parse the block's tool input either. The assistant leaves that block out when it assembles the final message.